The Anthropic organization you link to an AWS account, when setting up zero data retention (ZDR) for your end customers on Amazon Bedrock, should be the organization on the Claude API that holds your user profiles. The choice matters because you can't unlink an AWS account yourself afterward. A different path applies if your user profiles are on Claude Platform on AWS: in that case, ask your Anthropic account team how to get ZDR.